Someone whose admin manages plugins may find that the Design plugin has not been made available in Claude Cowork. That does not block a design system drift review. A plain prompt asking Claude to compare the screens and pull requests in a working folder with the design system, and to list each drift with a severity and a fix, runs with no plugin installed. Adding the Design plugin is a step that can be skipped.